Is a given model usable for an autonomous agent? Check its family:

- Opus has seven IDs: `claude-opus-5-6`, `claude-opus-5-5`, `claude-opus-5`, `claude-opus-4-8`, `claude-opus-4-7`, `claude-opus-4-6`, `claude-opus-4-5-20251101`.
- Sonnet has four: `claude-sonnet-5-6`, `claude-sonnet-5-5`, `claude-sonnet-5`, `claude-sonnet-4-6`.
- Mythos has four: `claude-mythos-5-2`, `claude-mythos-5-1`, `claude-mythos-5`, `claude-mythos-preview`.
- Fable has three: `claude-fable-5-2`, `claude-fable-5-1`, `claude-fable-5`.
- Haiku has two: `claude-haiku-5-5`, `claude-haiku-4-5-20251001`.

Together these make up the list of models supported by Claude Managed Agents, which is in beta.